"[Retiring] Intuit QuickBooks", a Claude connector scheduled to stop working in January 2027, reports on money owed in both directions through A/R and A/P aging. These aging views show who owes the business money and which bills are coming due. The connector also breaks down sales by customer or by product, so that a user can find what is driving revenue.